Restream is a plugin in the Claude marketplace, listed at claude.com/marketplace/plugins/restream. Its tagline reads "Create and manage live streams on 30+ destinations," and the listing presents that work as something a user does directly from Claude. The page carries an "Add to Claude" button and names the tools the plugin supplies, among them `create_event`, `edit_event` and `list_channels`.